Re-resolution is the mechanism by which Claude Managed Agents (beta) keeps vault credentials current. A vault is the set of credentials associated with an end user, and the platform resolves those credentials again periodically, both while a session runs and over the vault's lifecycle. As a result, a rotated, archived or deleted credential takes effect in sessions already in progress, with no restart. For `mcp_oauth` credentials, which hold OAuth tokens for MCP servers, re-resolution has a second job: it refreshes the access token when that token has expired.